Priya administers Slack for a logistics company, and a dispatcher has asked her to "add" a particular AI model so that Claude can use it in their channel. She wants to know who decides what appears on the menu.

In Claude Tag, the way a team works with Claude in Slack on Team and Enterprise plans, two parties shape that menu. Anthropic manages the list of models on offer. The organization's settings then narrow that list to the models its members can use. Priya's settings therefore work as a filter on Anthropic's list.

To tell the dispatcher what is left after that narrowing, she can ask in any thread:

```text
@Claude what models can I use here?
```

Model choice in Claude Tag isn't available on individual plans (Free, Pro, Max, or Ultra) or for third-party deployments.